The marketing-campaigns skill in anthropics/commerce-agents separates reading from changing. A campaign review only reads the figures. A draft, a copy change or a budget move is staged, which in this repository means it waits for a person's approval. Scheduling, sending and spending are not done by the merchant agent: they happen in the host's campaign system after approval. The skill instructs Claude to say so whenever it hands a change over to the operator.